**Q: I saw `x-api-key` masked in the debug output, so I take it the Anthropic TypeScript SDK scrubs everything sensitive?**

The redaction is narrower than that. The SDK redacts some authentication-related headers, such as `authorization` and `x-api-key`. It makes no such promise for bodies.

```typescript
const client = new Anthropic({ logLevel: "debug" });
```

With this setting, the SDK logs HTTP requests and responses, including headers and most bodies. Sensitive data in request and response bodies might therefore still be visible in the output.

These log messages are also intended for debugging only. Their format and content may change between releases, so code that depends on their wording or layout can break after an upgrade.